**Q: First time wiring up the Zoom Video SDK in a WinForms project. In what order should my C# code call things?**

The Zoom plugin's Windows UI integration guide (anthropics/knowledge-work-plugins) gives five steps for the C# layer. Create `new ZoomSDKInterop()`, the high-level C# wrapper, which creates the C++/CLI `ZoomSDKManager`. Subscribe to events such as `SessionJoined`, `PreviewVideoReceived` and `RemoteVideoReceived`. Call `Initialize()` to initialize the SDK, then `JoinSession(...)` to join, and finally `StartVideo()` to start the camera and preview. The first three steps appear in `MainForm.cs`:

```csharp
_zoomSDK = new ZoomSDKInterop();

_zoomSDK.SessionJoined += OnSessionJoined;
_zoomSDK.PreviewVideoReceived += OnPreviewVideo;
_zoomSDK.RemoteVideoReceived += OnRemoteVideo;

_zoomSDK.Initialize();
```

Event subscriptions come before `Initialize()` in this sequence.